**Design note: a history viewer for Claude API memory stores (beta)**

*Goal.* Show a table of memory versions, each being one recorded change to a memory, and open any row to see its text.

*Table.* The table comes from a list operation. The optional `view` query parameter determines whether each `memory_version` includes its `content`, and list operations default to `basic`. We keep that default. Switching the list to `full` would bring the content along, but a list in `full` view is capped at 20 items per page.

*Detail panel.* Opening a row calls Retrieve a Memory Version for that one entry. Retrieve operations default to `full`, so the panel needs no `view` setting.

*Author display.* The sample retrieve response represents both `created_by` and `redacted_by` as actor objects of this shape:

```json
{
  "session_id": "x",
  "type": "session_actor"
}
```

The panel shows `session_id` when `type` is `"session_actor"`, and one rendering component serves both fields.

*Deleted memories.* History outlives its memory, since versions are part of the store and stay when a memory is deleted. The viewer therefore keeps showing those entries. It must not promise unlimited history: a version is retained for at least the version retention period from when it was written, unless the whole memory store is deleted.